Artifacts are the form that Claude Design work takes inside Claude. Starting a new design, design system, or slide deck in Claude creates an artifact. Existing work ends up the same way: a project from standalone Claude Design (claude.ai/design, closing December 14, 2026) turns into an artifact once it is moved to Claude, and it then appears on the Artifacts page.